**I assumed our pilot developers should simply use Claude Code on everyday tasks for a while to learn what we need to customize. Is that too unstructured?**

Your assumption matches Anthropic's advice. Its guide "Scaling agentic coding across your organization" lists this first among the tasks for a pilot group: ask them to spend time using Claude Code for common use cases. The guide gives two reasons. It calls hands-on use "the best way to realize what customizations are useful," and it says the same practice makes sure the tool works well with your codebase. Customizations such as custom slash commands and CLAUDE.md context files appear as further pilot tasks in the same list.